**One extra certificate, and we never saved the old fingerprint. Revoke it?**

*Checking our Claude Enterprise MCP tunnel after an incident.*

Test three conditions first. An unrecorded certificate authority (CA), old or new, accounts for one certificate on the tunnel's page only if all are true:

1. A case for an extra CA applies: a failed or unfinished replacement, a lost CA, a previously connected install that prints nothing or a fingerprint missing from **Certificates**, or a return to the old CA.
2. A running proxy might still serve that CA.
3. You have no record of its fingerprint.

When all three hold, the Owner revokes no certificate on the tunnel, contacts your Anthropic account team, and still checks the tokens. If any condition fails, the unrecorded CA doesn't account for the certificate.